**Thirty-day retention until eligibility is confirmed**

Use the model with 30-day retention unless eligibility for zero data retention has been confirmed by Anthropic. That is the starting position for an organization that reaches Claude Opus 5.6 through a cloud provider and does not run a platform offering Claude to its own customers. To move off it, the organization puts the question to its account team, asking about that provider specifically. Where the provider is Amazon Bedrock, confirmation may also come from AWS.